A mid-career developer is wondering what his days will consist of as AI writes more of the code, and he asks his mentor for an example from a real company.

The mentor points to Block, maker of Square and Cash App. In an October 2026 interview with Anthropic, Bradley Axen, Block's Head of AI Capabilities, said the biggest impact of AI on work at Block was on how the company builds things, adding that "you couldn't overstate how impactful that is." He dated the beginning to 2025, with tools like Claude Code, which at the time required a lot more manual intervention. As models became more intelligent, he said, design and engineering work shifted toward three activities: designing the code migrations themselves, reviewing agent behavior, and building more customer-facing features. Axen said that building such features was always the goal.